Each `spawn-runner` hook invocation by a Claude Code self-hosted orchestrator, the autoscaling process that starts runners, is counted with a result of `ok`, `retryable`, or `non_retryable`. Excluding `ok` leaves the failures, and over three of them in a 5-minute window match this per-pod Prometheus query:

```
sum by (pod) (increase(claude_code_self_hosted_orchestrator_spawn_hooks_total{result!="ok"}[5m])) > 3
```

The sample alert using it, with `for: 5m` and severity `warning`, is `ClaudeOrchestratorSpawnHookFailing`; the 3 is adjustable. Self-hosted environments are offered in public beta to Team and Enterprise plans.